# A conversation about trusting third-party tools in Inference hooks

*Two engineers are writing policy for their AI security server, the HTTPS service that returns verdicts for Inference hooks in a Claude Enterprise organization. They are looking at tool call frames, which list the tool calls Claude produced.*

**Priya:** Every `tool_use` block has `tool_info.type`. Can I allow anything marked `"third_party"`?

**Tom:** That value means the tool lives on a server Anthropic knows of, like a connector or an MCP server. Knowing of it isn't vetting it. Another tool can also share the same type or the same name, so neither one justifies an allow alone.

**Priya:** What are the other values?

**Tom:** `"platform"` is run by the Claude API while it serves the request. `"application"` is run by Anthropic as part of the application that made the request. `"client"` covers everything else, usually tools the calling application runs. More may come. For a value we don't recognize, we still return a verdict, not an error, and we expect no other field beside it.

**Priya:** Then what pins down our MCP server?

**Tom:** `origin` together with `verified_origin` set to `true`. `origin` is the scheme, host and non-default port, and the flag is `true` only when Anthropic connects to the server itself.

**Priya:** So `false` signals an impostor?

**Tom:** No, it only says Anthropic hasn't confirmed the origin. And a missing `origin` means unknown, not safe. The address can be private too, even `localhost`.

**Priya:** Will missing fields be `null`?

**Tom:** They're left out. There are at most five: `type`, `tool_type`, `toolset_name`, `origin` and `verified_origin`. Only `type` is on every tool, so `{"type": "client"}` is a complete `tool_info`. It describes who runs or provides the tool, not what the tool can reach.